**Q: TypeScript, Anthropic SDK. I just want Claude's final answer after the tools have run. How?**

Await `client.beta.messages.toolRunner()`. This beta tool runner executes the tool loop and gives you the final message. Read its text by looping over `content` and keeping blocks whose `type` is `"text"`.

```typescript
import Anthropic from "@anthropic-ai/sdk";
import { betaZodTool } from "@anthropic-ai/sdk/helpers/beta/zod";
import { z } from "zod";

const client = new Anthropic();

const getWeatherTool = betaZodTool({
  name: "get_weather",
  description: "Get the current weather in a given location",
  inputSchema: z.object({ location: z.string() }),
  run: async (input) => JSON.stringify({ temperature: "20°C" })
});

const finalMessage = await client.beta.messages.toolRunner({
  model: "claude-opus-5-6",
  max_tokens: 1024,
  tools: [getWeatherTool],
  messages: [{ role: "user", content: "What's the weather like in Paris?" }]
});

for (const block of finalMessage.content) {
  if (block.type === "text") {
    console.log(block.text);
  }
}
```